**Streaming a Claude message in C#**

*My C# app waits for Claude's whole answer before showing anything. Can I get output as it comes, and do I need a different request type?*

The request type stays the same. In the Anthropic C# SDK, `CreateStreaming` accepts a `MessageCreateParams` object, just as `Messages.Create` does. Swap the method and consume the result with `await foreach`:

```csharp
using System;
using Anthropic;
using Anthropic.Models.Messages;

AnthropicClient client = new();

MessageCreateParams parameters = new()
{
    MaxTokens = 1024,
    Messages = [new UserMessageParam { Content = "Hello, Claude" }],
    Model = Model.ClaudeOpus5_6,
};

await foreach (var message in client.Messages.CreateStreaming(parameters))
{
    Console.WriteLine(message);
}
```

Each pass through the loop handles one chunk of the response as it arrives.